`ip_allowlist_would_lock_out` is a 400 code from the Claude Admin API's IP allowlist endpoints (beta), returned when the allowlist is on and the new list omits the address you send from. Add a range covering the address in `current_ip`. The code appears in `error.details.error_code`, and `current_ip` sits beside it in `error.details`. Two related codes also apply only while the allowlist is on. 400 `ip_allowlist_cannot_remove_last_range` refuses an empty list, so keep a range or turn the allowlist off in settings first. 403 `ip_not_in_allowed_range` refuses a request from an unlisted address.